**"Needs approval" as the connector default for new roles (Claude Enterprise)**

"Needs approval" is the level that a newly created custom role in a Claude Enterprise organization has on every connector. At this level the connector's tools are all available, but members confirm each call. The create-role flow steps through the Connectors tab, so the admin sees the default before saving. From there, any connector can be raised to "Always allow" or lowered to "Blocked" as needed.